Two colleagues at a ski resort disagree about their lift-staffing assistant. They want short progress lines on screen during long reasoning. One says that Bedrock supports them on every model, and the other remembers a restricted list.

Each is recalling a different entry. Thinking titles, the streamed status lines that say what Claude is working on, have two availability entries for Bedrock. Amazon Bedrock itself is beta on the Messages API for "All models". Amazon Bedrock (`bedrock-runtime`) is also beta but covers a named list of models, and on that endpoint Claude 4.6 and earlier models might reject the `thinking-display-titles-2026-12-01` header with a 400 error.

The team therefore checks which of the two it calls. On `bedrock-runtime`, it confirms that its model is on the list. If the header is rejected, it omits the header and uses a display value other than `"titles"`.